Claude Platform on AWS and the first-party Claude API share an operator, Anthropic, and therefore an API surface. Parity is same-day, although some individual features are exceptions, so availability is worth checking per feature. Amazon Bedrock differs on each point. It is partner-operated, meaning AWS runs the service, its release schedules vary, and it offers a subset of the features.